Finding brand drift in a batch of copy, meaning places where the writing departs from the brand's approved standard, starts with supplying the approved voice rules, terminology and evidence for claims to check against. One skill in the Claude marketplace plugin Brand Tone Skills - Automations.app is listed for this comparison, and it also puts concrete revisions in priority order and maintains a transparent audit rubric. Its name is brand-voice-consistency-review.